# Design Note: Record-Keeping for an Eval Hill-Climbing Loop on a Claude App

A hill-climbing loop (`/claude-api hillclimb`) alternates between changing a Claude-powered app and scoring it on a fixed eval. This note covers what the loop records and why. The flow directory is where the loop's working files live.

**State is written per round.** Saving only at the end loses everything to an interruption. After each round the loop updates `_state.json`, and together with the `vN/` round directories that lets a new session continue from the exact stopping point. When the proposer/analyzer, which suggests changes, runs as a long-lived session of its own, the flow directory also holds the traces and scores it received and its rationale for each change. The proposer can then be rebuilt along with the scores.

**Every attempt carries a failure class.** The classes are refusal, harness-or-serving error, timeout, and genuine failure. They keep safety refusals from being averaged in with capability misses, and they mark harness-killed attempts as belonging to neither group. Reports list refusal-zeros and capability-zeros separately.

**The scrub rule predates the data.** Anomalous zeros, such as a completed attempt scoring 0 with far less wall-clock time and far fewer requests than the task normally needs, are removed only by a pre-registered rule. Raw and scrubbed scores both appear in the report.

**Spend is derived from files.** Where cost is a guardrail, each round recomputes cumulative spend from the `results.jsonl` files and adds the billed usage of failed attempts in `errors.jsonl`. The total is compared with the agreed ceiling. Going over requires the user's approval in advance, and if the test score is clearly still rising at the limit, the loop offers to continue.